**Q: So I kicked off a BigQuery job in the background and now I'm staring at nothing. How do I find out whether it's finished, or whether it blew up?**

Poll it with `jobs.get`. The bigquery-api skill in Anthropic's claude-tag-plugins repository lists this BigQuery REST method as `GET /projects/{p}/jobs/{jobId}`, where `{p}` is the project and `{jobId}` identifies the job. It takes one parameter, `location`.

The response includes `status.state`, which is one of `PENDING`, `RUNNING` or `DONE`, and that tells you how far the job has progressed. For errors, look at `status.errorResult` and the `status.errors[]` array. The same response also returns the job's `statistics`.